**New to Claude Code plugins, sorry if this is basic. After I install Pyright LSP, do I have to start something by hand each time I want it to check my Python?**

No manual start is needed. Once the Pyright LSP plugin is installed, its language server activates automatically when you open Python files. That language server is Pyright, Microsoft's static type checker for Python, which the plugin integrates into Claude Code.

From there, according to the plugin's Claude marketplace listing, Claude uses Pyright's diagnostics for two purposes: identifying type errors and providing more accurate code suggestions. Diagnostics here are the findings that Pyright reports about your code, such as type errors.